**Briefing: Zoom Participant Reports After a Meeting**

**What it is.** Pattern 5 in the partner-built Zoom plugin for Claude (anthropics/knowledge-work-plugins) is called REST API + Reports. It requires only the `zoom-rest-api` skill and returns historical data, not real events. The plugin's guide suggests it for batch processing, historical analysis, audit logs, compliance reports, backup/recovery systems and jobs without real-time needs.

**Endpoints.** The sample makes three calls under `https://api.zoom.us/v2`, each with a Bearer access token:

- `/meetings/{meetingId}` returns meeting metadata.
- `/past_meetings/{meetingId}` returns details of a past meeting.
- `/report/meetings/{meetingId}/participants` returns the detailed participant report.

```javascript
async function getParticipantsList(meetingId) {
  const token = await getAccessToken();

  const response = await axios.get(
    `https://api.zoom.us/v2/report/meetings/${meetingId}/participants`,
    { headers: { 'Authorization': `Bearer ${token}` } }
  );

  return response.data.participants;
}
```

The list of participants sits in `response.data.participants`.

**Timing.** The report has to be fetched after the meeting is over. Code typically polls or waits for the `meeting.ended` webhook, and the sample then prints each person's `name` and `duration`:

```javascript
const participants = await getParticipantsList(meetingId);
participants.forEach(p => {
  console.log(`- ${p.name}: ${p.duration} minutes`);
});
```

**Limits.** The guide cautions that the Reports API is unsuitable for real-time monitoring. It provides data only after a meeting ends and offers no integration with WebSockets or webhooks, so the recommended uses are auditing, analytics and compliance.